**The conversation column got narrower after an update**

Ben and Olga share a desk and both use Code in Claude Desktop on wide monitors. After an update, Ben's conversation shrank to a slimmer column, while Olga's looked the same as before. Ben suspects a display bug.

The difference is intended. Claude Desktop v1.19367.0 (2026-07-07) changed the default width of the Code transcript, which shows the conversation, and of the composer, where messages are typed, to a narrower, more readable column. A width already chosen in Settings → Appearance is preserved. Olga had picked a width there earlier, so hers was kept. Ben had never chosen one, so he received the new default. If he prefers a different width, Settings → Appearance is where he chooses it.